`resourceSubscriptions` is an optional array of strings in the `SubscriptionFilter` of a Model Context Protocol (MCP) `subscriptions/listen` request, as defined in version 2026-07-28. Each string is a resource URI, and listing a URI subscribes the client to `notifications/resources/updated` for that resource. The field replaces the former `resources/subscribe` RPC.

```json
"notifications": {
  "resourceSubscriptions": ["file:///project/config.json"]
}
```